**Where in `messages` is a `tool_removal` or `tool_addition` announcement allowed to sit?**

Directly after a user message. On the Claude API, these tool-change blocks travel in an appended `role: "system"` message (beta `mid-conversation-tool-changes-2026-07-01`), the append-only way to change tools on preserved-thinking models such as Claude Fable 5.2. The user turn that returns your `tool_result` blocks counts, so it is a natural place in an agent loop.

One position catches people out. If the last message is a paused assistant turn that ends in a server-tool result, a text-only system message is accepted there, but a tool change returns a 400. Resume the paused turn first, then send the tool change once it can follow a user message.